Quantium's bottleneck at the time of its Q&A with Anthropic was hiring, according to Justin Spratt, Executive, AI Partnerships at the Australian AI and data analytics company. He said the firm was bringing on roughly 100 new AI-skilled people into an organization of more than 1,200, and that it was doing so just to keep pace with the work in front of it.